**`azureCloud` and US Government clouds**

`azureCloud` is the setting that the local Microsoft 365 connector uses for GCC High and DoD in Claude Desktop deployments on third-party inference. The local connector, which is part of the desktop app, has built-in support for US Government clouds. The Anthropic-hosted remote connector differs: US Government clouds require a separate connector deployment, which an organization arranges by contacting its Anthropic representative.